**Minimal overhead locally, persistent connections remotely**

Persistent connections to remote servers are maintained by Server-sent events (SSE) and Streamable HTTP, while minimal overhead for local servers comes from Stdio transport. Anthropic's article of October 31, 2025 names these as the transports of the Model Context Protocol (MCP), the open standard that AI agents and chatbots such as Claude use to connect with external applications.